**Exiting without approving the plan by accident**

Claude Code has presented its plan and is asking how to proceed, but you want to leave plan mode without accepting the proposal. The first key to press is `Esc`. At the approval prompt, `Shift+Tab` counts as approving the plan, so using it straight away has the opposite effect from what you intended. Once there is no approval prompt open, `Shift+Tab` is the shortcut that takes the session out of plan mode.